**Q: Claude logged in to a site for me a few days ago, and today it got in without asking for my passkey. Why?**

Its browser was probably still signed in. With Claude's saved logins (beta, rolling out gradually on Pro, Max, and Ultra plans in the US), saving a login and signing in to a site are separate actions. After a sign-in, the browser can stay signed in until the site ends the session or someone signs out. How long depends partly on the browser:

- The cloud browser, used by Claude and Claude Duet, can stay signed in for up to seven days after it's last used. In Claude Duet, this applies across your chats and tasks.
- The built-in browser in Claude for Mac can stay signed in for future sessions on that computer.